Listing plugins, looking up versions and downloading a version's files in a Claude Enterprise organization do not always call for a newly created key. If an existing key carries `read:org_audit`, it can call the Plugins API endpoints that ask for `read:plugins`. The same holds for a key with `read:compliance_org_data`, provided the Compliance API is switched on. Marketplace validation is where the equivalence ends: `read:plugins` includes it, while those two read-only scopes do not.